**Two Claude Enterprise controls: Inference hooks and the Compliance API**

Security, legal, and compliance teams at Claude Enterprise organizations have two features built for their work: Inference hooks and the Compliance API. The audience is shared, but the features differ in timing and in which party starts the exchange.

*Timing.* Inference hooks operate inline, meaning that they sit in the path of a request and act before inference runs. A user submits a prompt, the check takes place, and only an allowed request continues to the model. The Compliance API enters later. It works after the fact, on events that have already taken place.

*Direction.* An Inference hooks deployment depends on an AI security server, which is an HTTPS service operated by the organization or its security vendor. Anthropic is the caller: it sends that server an HTTPS `POST` carrying the conversation transcript and waits for an allow or deny verdict, within a timeout that is 5 seconds by default. With the Compliance API the roles are reversed, and the organization makes the calls to Anthropic's API.

The difference in direction shapes what a developer builds. For Inference hooks, the developer writes a service that receives requests from Anthropic and answers them in time. For the Compliance API, the developer writes a client that requests records from Anthropic.

One scope condition deserves attention: Inference hooks are available only to Claude Enterprise organizations. Claude Platform organizations, which have API access through the Platform, are out of scope, and the feature is not offered on Amazon Bedrock or Google Cloud.